Every privacy impact assessment (PIA) and data processing agreement (DPA) must agree with what a company has publicly promised. To make that check possible, Claude is told to read the privacy policy during setup and pull out each commitment: which data categories are collected, for what purposes, retention, third parties and user rights. The PIA skill later checks against those promises. The instruction belongs to the `cold-start-interview` skill of the privacy-legal plugin in Anthropic's claude-for-legal repository.